**Archive Federation Rule with curl**

The Claude API's Archive Federation Rule endpoint is called with an empty POST:

```bash
curl https://api.anthropic.com/v1/organizations/federation_rules/$FEDERATION_RULE_ID/archive \
    -X POST \
    -H 'Content-Length: 0' \
    -H 'anthropic-version: 2026-10-21' \
    -H "Authorization: Bearer $ANTHROPIC_API_KEY"
```

`$FEDERATION_RULE_ID` holds the ID of the rule to archive. Despite the variable name `$ANTHROPIC_API_KEY`, the bearer credential must be an OAuth access token with the `org:admin` scope, since Admin API keys are not accepted. The `anthropic-version` header is optional.